**Q: Can my MCP server store task state per connection and throw it away on disconnect? Seems simplest.**

No. When your MCP server answers a Claude Code `tools/call` with a task (a handle for long-running work that Claude Code checks on with `tasks/get`), the `taskId` has to remain answerable across connections. After someone resumes a Claude Code session, Claude Code asks about the task on a new connection, using the same ID.

This happens in ordinary use: a person can exit while a remote server's task runs and resume the session later. Claude gets the result then only if your server still knows the task. Key your task records by `taskId` rather than by connection, so that any connection can look them up.